**My Claude Code plugin needs a server URL from each person who installs it. Do I have to tell them to hand-edit `settings.json`?**

No. Declare the values in the `userConfig` key of the plugin's manifest, `.claude-plugin/plugin.json`, and Claude Code collects them in a configuration dialog. Every option you list becomes a field: its `title` is the label, and its `description` is shown underneath.

```json
{
  "name": "my-plugin",
  "userConfig": {
    "api_url": {
      "type": "string",
      "title": "API URL",
      "required": true,
      "description": "Base URL of your team's API"
    }
  }
}
```

With this manifest, the user sees a field labeled "API URL" and the line "Base URL of your team's API" below it, and never has to touch `settings.json`.